A student named Ada is writing a script that looks up version histories of Model Context Protocol (MCP) servers. She pastes each server's name straight into the request address, so the slash in `io.modelcontextprotocol/everything` ends up looking like one more path separator.

The MCP Registry REST API (in preview) requires that URL path parameters be URL-encoded. That covers `serverName` and `version` in endpoints such as `GET /v0.1/servers/{serverName}/versions/{version}`. URL-encoding swaps special characters for percent codes, and the slash becomes `%2F`. The name `io.modelcontextprotocol/everything` therefore has to be sent as `io.modelcontextprotocol%2Feverything`:

```bash
curl "https://registry.modelcontextprotocol.io/v0.1/servers/io.modelcontextprotocol%2Feverything/versions"
```

Ada changes her script to encode both the server name and the version before it inserts them into the path.